**Engineer's logbook: first day on Claude Models on Google Cloud (Anthropic managed)**

**09:10.** The goal is to get three internal tools, written in C#, Ruby and PHP, ready for this platform. Anthropic operates the Claude API here, and our Google Cloud project supplies the credentials, the IAM access control and the Marketplace billing.

**09:40.** Nobody at the company has used it before, so first-time setup comes ahead of code. It has three parts: a subscription through Google Cloud Marketplace, two services to enable, and an Anthropic organization. I asked our cloud administrator to cover the first two.

**13:15.** Setup is finished. The C# tool went first, with `dotnet add package Anthropic.GoogleCloud`:

```csharp
using Anthropic.GoogleCloud;

var client = new AnthropicGoogleCloudClient();
```

**14:05.** Ruby has no separate Anthropic package to add, but the SDK needs the `googleauth` gem alongside it, so the command is `gem install anthropic googleauth`:

```ruby
client = Anthropic::GoogleCloudClient.new
```

**14:50.** PHP follows the same pattern with a differently named library, `google/auth`. I ran `composer require anthropic-ai/sdk google/auth`:

```php
use Anthropic\GoogleCloud\Client;

$client = new Client();
```

**15:30.** All three constructors take no arguments in these snippets, so the values come from the environment. I set `ANTHROPIC_GOOGLE_CLOUD_PROJECT` and `ANTHROPIC_GOOGLE_CLOUD_WORKSPACE_ID`; the client raises an error when it has neither a workspace ID nor a base URL. I also noted in each README that these clients are in beta.